**The `read:compliance_review_items` scope for Compliance Access Keys**

`read:compliance_review_items` is the scope a Compliance Access Key needs in order to call `GET /v1/compliance/review/items/{item_id}`, the beta endpoint of the Claude API's Compliance API that retrieves a flagged message. One exception applies: a key belonging to a parent organization, or to an organization under a parent, can use `read:compliance_user_data` or `read:org_audit` in its place.